**`stop_reason` as the second check in Resumable Messages (Python SDK)**

`stop_reason` is read after the token check in Resumable Messages (Claude API beta, header `resumption-2026-10-08`). Once a response has no `available` resumption token, this field tells the client what comes next. A value such as `end_turn` means that the turn is over. Six values each call for the handling defined for that stop reason:

```python
NEEDS_HANDLING = {
    "max_tokens", "server_timeout", "pause_turn",
    "model_context_window_exceeded", "tool_use", "refusal",
}
needs_handling = response.stop_reason in NEEDS_HANDLING
```

Tool calls in a refused response must not be run.